A request to buy, source or price vinyl flooring (LVT, LVP, SPC, WPC) or ceramic or porcelain tile for floors and walls, for any US project, is the situation that one part of a Claude marketplace plugin is meant for. That includes a person asking for tile or vinyl resembling a photo. The part is `flume-search`, included in the Flume plugin.